**Can a message-reading token be limited to one workspace?**

Getting the token for a single workspace doesn't narrow it. On Claude Platform, the access token used to read the flagged messages in Anthropic's Safety Cases reaches every workspace of the organization it belongs to. You need your Claude Console organization's admin role to get it. When you set up message reads with the beta Safety Cases API, the scope to request is `flagged_messages:read`.